**Finding which cloud account asserted an identity in compliance activities**

To trace a federated caller in the Claude Compliance API's activity feed back to the cloud account its organization is bound to, look inside the `provider` object of the `federated_actor`, the actor type for externally asserted identities. A GCP project appears as `project_number` when the provider type is `gcp`, and an Azure subscription appears as `subscription_id` when it is `azure`. AWS records give two values: the bound account in `account_id`, and the IAM principal that asked for the token, expressed as an AWS-signed ARN in `signed_principal`. Both belong to the provider of type `aws`.